**MCP protocol revision 2026-07-28 and Claude Code channels**

MCP protocol revision 2026-07-28 prevents a Claude Code channel from registering when the channel's server negotiates it. A channel is an MCP server that pushes events into a running session, and the feature is in research preview. Admin approval doesn't change the outcome: a channel that appears on the organization's `allowedChannelPlugins` list, the managed setting naming which plugins may register, still fails to register if its server negotiates that revision.